**Choosing the tab for a browser action in the Claude Messages API**

The active tab is where the Claude Messages API's `find`, `form_input` and `get_page_text` browser actions operate if their input names no tab. The `find` input below omits the tab, so the search runs in the active one. To say which tab should be acted on, each of the three inputs offers the same optional field, typed as a string or null and called `tab_id`.

```json
{ "query": "search bar" }
```